Risk detection, on a self-hosted Claude Managed Agents server, has two reasons to send email. One is a daily check that finds new high-risk sessions. The other is that it has paused an agent. Both kinds of message travel through an SMTP server that you connect to the Managed Agents server. That email connection is set up once, on the server, before risk detection is turned on.